**I've read Anthropic's Consumer Terms of Service and Privacy Policy, so I know the rules for my company's Claude Team account. Anything else I should check?**

Yes, because those two documents may not cover that account. Anthropic's Consumer Terms of Service and its Privacy Policy do not apply to use of the Claude for Work plan, meaning Team or Enterprise, where Anthropic acts as the data processor.

What governs your Work account is the agreement between Anthropic and your organization, and your organization's Primary Owner is the contact for its details. The Privacy Policy still describes how Anthropic collects, uses and shares personal information when Anthropic acts as a data controller in providing Claude services to your organization.